**Q: Any way to halt the daily brief from its preferences file?**

Use the Stop condition, the last part of the example preferences file in the daily-brief quickstart (anthropics/claude-quickstarts, `managed-agents/daily-brief`). It contains one line:

```markdown
## Stop condition

- Keep running until this line says `STOP`.
```

The scheduled Claude Managed Agents agent, which posts a weekday brief to Slack, is told to keep running until that line says `STOP`. You make the edit yourself, in the Console or with `scripts/seed-preferences.sh`, because the agent cannot edit the file. It reads the preferences at the start of every run, so the next run follows the change.